A code reviewer at a game studio wants to open the actual files of an add-on that an artist built for personal use. She needs the contents as they were stored, and she wonders whether her download might be logged anywhere.

Download Plugin Version Archive, part of the beta organization Plugins API on the Claude platform, returns one version's `.zip` archive exactly as stored:

```
GET /v1/organizations/plugins/{plugin_id}/versions/{version}/content
```

She fills in the Plugin's ID and the version she wants. On the logging question, downloads of Plugins from members' personal plugin marketplaces can be recorded on the Compliance API activity feed. Because the artist's Plugin sits in a personal plugin marketplace, her download is one that can be recorded there.